**Q: Oops, I typo'd the bucket name while registering Google Cloud customer-owned storage through the Admin API. No workspace uses it yet. How do I edit it?**

You replace the record. In Enterprise Frontier Safeguards (beta), registration creates an External Storage, which is Anthropic's record of your bucket. To change one of its `provider_config` fields, such as `bucket_name`, `project_number`, or `region`, delete the External Storage and register the bucket again with the corrected value. This procedure applies while no workspace is using the bucket, which matches your situation.

Registration alone creates nothing in Google Cloud. After registering again, use the `id` from the new response in the remaining setup steps.